**What controls which Skills Claude is allowed to draw on in a given request? I've been hunting for a setting and can't name it.**

The control is the `container` parameter of the Claude Messages API. It holds a list called `skills`, usually written `container.skills`, and that list specifies the Agent Skills Claude can use. Every item is an object with `type`, `skill_id` and `version`. This Python SDK argument makes Anthropic's Word Skill available:

```python
container={
    "skills": [{"type": "anthropic", "skill_id": "docx", "version": "latest"}]
}
```

Pass it to `client.messages.create` next to `model`, `max_tokens` and `messages`. Two other conditions apply to the same request: code execution must be enabled in `tools`, and the model must support that tool (`claude-opus-5-6` is one that does).